`shared/currency-and-locale.md` is the file in Anthropic's Small Business plugin that holds the currency rule followed by the month-end-prep skill. For a Xero ledger, the skill tells Claude to write every amount in the close packet with the organisation's currency code, as in `AUD 12,400`, and never with a bare `$`. The currency itself is the organisation's base currency, which the Xero connector tool `get_organisation_info` returns when the business context does not already have it.